**Q: Claude Code printed "Refusing to use <path> as an isolation worktree". That worktree already existed from an earlier run, so why is it being inspected now?**

Claude Code checks a directory's git identity before it adopts the directory as an isolated checkout, whether for a session or for a subagent. An error starting `Refusing to use <path> as an isolation worktree` means the check ran and Claude Code declined the directory.

Creation isn't the only moment the check applies. It runs when Claude Code is creating a worktree, when it's entering an existing one, and when it's reusing one from an earlier run. A worktree left from a previous session is therefore checked again. The rest of the message gives the reason, and that ending determines the recovery.